The tiktok-results-recap skill writes a plain recap of TikTok Ads results for a week, a month or any two periods. It ships in TikTok Ads Skills by PaidSync.ai, a plugin listed in the Claude marketplace. The listing says the recap covers cost, conversions, cost per result and return, both against target and against the previous period, along with what moved and why.